Four questions make a useful review before Claude controls a desktop, especially one connected to the internet, where the risks grow. Is it a dedicated, minimal-privilege VM or container, to prevent direct system attacks or accidents? Are account logins and other sensitive data out of the model's reach, to prevent information theft? Is internet access limited to allowlisted domains, to reduce malicious content? Does a person confirm consequential decisions? These match the suggested precautions for Claude's computer use tool.